**Q: We want an agent to process earnings overnight. Does Anthropic suggest anything to start from, or do we design every step ourselves?**

Anthropic's guide "The AI investment firm" names Anthropic's financial services plugins as a starting point for those steps. The steps it means are the ones a scheduled agent performs on earnings night: reading the release, transcript and filings through connectors, comparing the results with consensus and with the team's model, updating the model, and drafting a first-take note. The guide's wording is that the plugins "are a starting point for these steps." The intended result is that the analyst begins the day with a marked-up model and a note to edit.